**Timeline of one srt session on Windows**

These stages follow a session of Anthropic Sandbox Runtime (srt), whose Windows support is alpha, from start to cleanup.

**Stage 1: `initialize()`.** Each session, srt tests its network fence by running connects as the `srt-sandbox` account. It uses the account's own token and copies with the integrity level lowered, and it tries each lowered copy on a socket created before the token is assumed and on one created after. If any of them gets out, srt refuses to start. Where the token that a sandboxed command gets does not let a lowered copy be assumed, the attempt is reported as not made (the `lowered-integrity-unprobed` residual), not as a failure.

Glob patterns in the filesystem settings are also expanded to concrete paths at this stage, so a matching path that appears later is not covered. Directory targets are supported too, and their ACEs (access control entries) inherit to the whole subtree.

**Stage 2: launch.** The `srt-win.exe` helper starts the command in two hops. Its broker uses `CreateProcessWithLogonW` to start a runner as `srt-sandbox`, and that runner spawns the target in a job object under a restricted token.

**Stage 3: the command runs.** It acts as `srt-sandbox`, not as the calling user. It has that account's isolated profile (`%USERPROFILE%`, `%TEMP%`, `HKCU`) and a fresh environment, to which only the broker's `PATH` and the generated proxy variables are added.

**Stage 4: `reset()`.** The ACEs that the session added are removed, except the write grants on `allowWrite` roots and the denies beneath them, which stay for the next session. Removal is refcounted across this user's concurrent hosts through the per-user session DB.

**After an unclean exit.** A crash-recovery pass on the next `initialize()` does the cleanup.